**Delivering Claude Code policy when sessions authenticate with federation**

To centrally configure Claude Code for sessions that use Workload Identity Federation, deploy the policy directly to the devices: through macOS managed preferences, the Windows registry, or a managed settings file such as `managed-settings.json`. This approach is called endpoint-managed settings. It is the right channel because the alternative, server-managed settings fetched from Anthropic's servers, depends on a fetch that doesn't use federation credentials.